**Drawing Claude's detections on the file I actually uploaded**

*I want an overlay on my original page image. I already converted Claude's pixel output into relative values between 0 and 1. What's left?*

One multiplication per axis. Relative coordinates are Claude's pixel positions divided by the resized width and height of the image it processed. Multiply them by the original width and height and you have pixels on your own file. In Python, for a 1075x1520 upload:

```python
rel_x, rel_y = 0.2, 0.75
print((rel_x * 1075, rel_y * 1520))  # (215.0, 1140.0)
```

Use the original dimensions in this step, not the resized ones, which would only hand Claude's own pixel values back to you. A bounding box in `[x1, y1, x2, y2]` form needs the same treatment for both corners.